A repository's Claude Approvals policy file can stop Code Review in Claude Code from reviewing a pull request automatically, by asking for no review on it. The **Claude Code Review** check reports this with the title **Code review not run: no policy rule uses it**. Automatic reviews return once a rule names Code Review, has a `verdict`, and matches the files that changed. For the pull request at hand, posting `@claude review` produces a review regardless of the policy.